**Filling in our vendor API inventory: what goes in the row for Claude project tagging?**

*The columns are release stage, version or feature identifier, and who has access. I've put "stable" for now because I assumed that all admin endpoints were.*

Change that cell. The Admin API for project tags, which sets reporting labels such as `cost_code` on claude.ai projects, has beta status. Your row should read:

- **Release stage:** beta
- **Identifier:** the beta header `ce-project-tags-2026-10-09`
- **Access:** eligible Claude Enterprise organizations only

The word "eligible" matters in the last column, since the API isn't described as open to every Claude Enterprise organization. One that is eligible has access without enabling anything. The Claude Help Center article "Track spend by cost code with project tags" tells you whether yours is among them.